# Reader question: "Can I replay last month's transcripts from our staging account?"

*Our service saves Claude Fable 5.2 conversations from the Messages API and builds the `messages` array itself. We want to replay them from a separate staging account as regression tests. What can go wrong?*

Start with the account. The Claude API discards Claude Fable 5.2 thinking blocks (the model's earlier reasoning) when a different account produced them. A transcript keeps its blocks only if you replay it through the originating account or through one linked to it, so find out whether staging is linked.

Next, look at what your harness stores. Every `thinking` block has to be returned unchanged on every turn, and that includes the empty ones, so remove any cleanup step that strips them.

The replay model matters as well. Claude Fable 5.1 can't read Claude Fable 5.2's blocks and runs without them, as it does when a router or fallback sends it live traffic. The Mythos models follow the same one-way pattern. Claude Mythos 5.2 reads Claude Mythos 5.1's blocks, so going from `claude-mythos-5-1` to `claude-mythos-5-2` preserves the reasoning. In reverse, the API drops the newer blocks and the request still succeeds.

Your harness can also expose accidental edits. The prefix check fails when `system`, `tools` or earlier messages change mid-conversation and thinking blocks are then sent back. Run a session with this beta header:

```text
anthropic-beta: thinking-binding-controls-2026-08-01
```

Set `thinking.block_binding.prefix_mismatch_behavior` to `"drop_block"`, log `input_transformations`, and fix the cause of each `prefix_binding_mismatch` entry. Once in production, keep watching either those entries or the 400 errors.